A ski resort's lift-maintenance planner began as direct Messages API calls to Claude Opus 5.5, each with this setting, which lets Claude determine whether and how much to think:

```json
{
  "thinking": {"type": "adaptive"}
}
```

The lead developer now assigns two ports: an older dispatch tool that reaches Claude through OpenAI SDK compatibility, and an overnight agent on Claude Managed Agents. Her ticket says to paste the same block into both.

Neither port can follow the ticket. Through OpenAI SDK compatibility, `"adaptive"` returns a 400 error, so the dispatch tool needs one of the values that work on that endpoint. In Managed Agents there is nowhere to paste the block, because an agent has no `thinking` field. Managed Agents sets the configuration itself: adaptive thinking, except on Claude 4.5 models, which get extended thinking against a fixed token budget that can't be changed. The block stays only in the Messages API code.